**Keeping an internal identity provider off the proxy (Claude apps gateway)**

Setting `HTTPS_PROXY` alone doesn't reroute a Claude apps gateway's identity provider traffic: discovery, JWKS, token, and userinfo calls stay direct by default. That flips when proxy-only egress (v2.1.277 or later) is active, since the provider's hostname then goes unresolved to the proxy. To keep an internal provider direct in that mode, set the `oidc.use_proxy` field to `false`. Outside that mode, `true` sends the calls through the proxy by checked IP address, or by hostname with `CLAUDE_GATEWAY_IDP_CONNECT_BY_HOSTNAME=1` on v2.1.331 or later.

```yaml
oidc:
  use_proxy: false
```